# Timeline of a Client View Session in the Zoom Meeting SDK for Web

Client View, the full-page interface of the Zoom Meeting SDK for Web, is driven by the `ZoomMtg` object imported from `@zoom/meetingsdk`. The Zoom plugin in Anthropic's knowledge-work-plugins repository lays out its calls in the following order.

**At the start.** The example runs `ZoomMtg.checkSystemRequirements()` and logs what it returns. An app serving users in China also points the SDK at the China-specific CDN with `ZoomMtg.setZoomJSLib('https://jssdk.zoomus.cn/{VERSION}/lib', '/av')`, which has to happen ahead of `preLoadWasm()`.

**Preparation.** `ZoomMtg.preLoadWasm()` loads WebAssembly in advance to speed up init, and `ZoomMtg.prepareWebSDK()` follows it.

**Initialization.** `ZoomMtg.init()` comes next. An app configured for Zoom for Government (ZFG) endpoints calls `ZoomMtg.setZoomJSLib('https://source.zoomgov.com/{VERSION}/lib', '/av')` and includes `webEndpoint: 'www.zoomgov.com'` among the init options.

**Joining.** `ZoomMtg.join()` is placed within the `success` callback of init.

**Right after joining.** Inside the join's own `success` callback, the example requests the attendee list and the current user:

```javascript
ZoomMtg.getAttendeeslist({});
ZoomMtg.getCurrentUser({
  success: (res) => console.log('Current user:', res.result.currentUser)
});
```

**During the meeting.** In-meeting events reach the app through `ZoomMtg.inMeetingServiceListener()`, which pairs an event name with a callback that receives `data`. Four names are shown: `onUserJoin` and `onUserLeave` for arrivals and departures, `onUserIsInWaitingRoom` for the waiting room, and `onMeetingStatus` for status changes.

```javascript
ZoomMtg.inMeetingServiceListener('onUserIsInWaitingRoom', (data) => {
  console.log('User in waiting room:', data);
});

ZoomMtg.inMeetingServiceListener('onMeetingStatus', (data) => {
  console.log('Meeting status:', data);
});
```